Looking up a molecule, looking up a target, pulling activity values, reading a drug's mechanism of action, listing drugs for an indication, and checking drug-likeness properties are six distinct jobs in drug discovery research. Claude has one tool for each when it works with the ChEMBL database. In that order they are `compound_search`, `target_search`, `get_bioactivity`, `get_mechanism`, `drug_search` and `get_admet`, which together form the six primary tool calls of the ChEMBL connector.